**Q: I'm new to Claude and don't really know what people do with it day to day. Is there somewhere I can just browse real examples?**

Claude Academy has a page for exactly that, at academy.claude.com/use-cases. It collects practical examples that you can browse across research, writing, coding, analysis, and everyday tasks. The collection is meant for people working solo as well as people working with a team, so it applies whether you use Claude on your own or alongside colleagues. Among the entries are short, concrete tasks such as "Clean up promotional emails" (15 min) and "Pull metrics from analytics dashboards" (10 min), both done with Claude in Chrome.